`sandbox.autoAllowBashIfSandboxed` is a Claude Code setting that lets most sandboxed shell commands run without an approval prompt, and it is off by default. Because of that default, placing commands in a sandbox (network or filesystem limits on what they can reach) does not by itself silence prompts in Claude Desktop Code sessions. In Manual and Accept edits modes, many sandboxed commands continue through Claude Code's regular permission flow and ask the user before running.